**I assumed Claude at the Garvan Institute was just something a couple of labs tried out. Was it only the scientists using it?**

No, the adoption was broader than that. Anthropic's customer Q&A on the Garvan Institute of Medical Research reports institute-wide adoption of Claude, covering research, operations and administration, so use extended beyond the labs into how the institute is run. On the technical side, the same Q&A gives a headcount: more than 20 of Garvan's software engineers and data scientists were actively using agentic development tools. That figure of 20+ refers specifically to those engineers and data scientists.